**Worked example: a monthly close with and without a Claude plugin**

A finance analyst can run a close task in Claude with a prompt like this one:

```
Here's our P&L. Materiality threshold is $25K. Decompose by price, volume, and mix. Check these GL accounts against the subledger. Format the JE with debits on top.
```

Claude can handle the request. The team, however, has to restate its close methodology every session, and the output might differ depending on who gives the instructions.

A plugin, a group of files that can teach Claude a specific job, packages the process as a skill that anyone on the team can run. Plugins are available on all paid plans (Pro, Max, Ultra, Team, Enterprise). The prompt shrinks to one line:

```
/monthly-close North America
```

Skills now load the chart of accounts, materiality thresholds, close calendar and narrative standards, so a new analyst gets consistent rigor. A skill can also carry supporting reference documents, such as playbooks, compliance frameworks or pricing matrices, that Claude loads when they are relevant.

The words after the command are an input. Skills can accept inputs, which is why `/close-package North America` and `/close-package Europe` run one process over different scopes.

Data arrives through connectors, the components that link Claude to tools, in this case the data warehouse. They let Claude pull what it needs mid-workflow and write results back, searching a tool broadly or looking in a specific place as directed. A team without connectors can still use the plugin by uploading data manually or describing the situation.

Because the close recurs, the skill can run as a scheduled task with the team's criteria applied each time. Skills can also chain, with one skill's output feeding the next.